A screening group runs assays on microplate equipment from several makers, and its automation engineer needs a lookup from each vendor's software to a parser.

The instrument-data-to-allotrope skill in Anthropic's Bio-Research plugin lists nine native allotropy parsers for plate readers (multi-mode, absorbance, fluorescence), each named by a Vendor enum value used in code. The .xlsx entries are Agilent Gen5 (BioTek) as `AGILENT_GEN5`, Agilent Gen5 Image as `AGILENT_GEN5_IMAGE`, Thermo SkanIt as `THERMO_SKANIT` and Tecan Magellan as `TECAN_MAGELLAN`. The .csv entries are PerkinElmer EnVision as `PERKIN_ELMER_ENVISION`, BMG LabTech Smart Control as `BMG_LABTECH_SMART_CONTROL` and Revvity Kaleido as `REVVITY_KALEIDO`. BMG MARS (CLARIOstar), `BMG_MARS`, takes .csv or .txt, and Molecular Devices SoftMax Pro, `MOLDEV_SOFTMAX_PRO`, takes .txt. Because Agilent and BMG each have two entries, the engineer's lookup must key on the software product as well as the maker.